Aisha coordinates a setup in which several Claude Code agents share a project. She wants her automation to have something to react to when a teammate is idle or a task is done, and she wants one agent limited in which helpers it may start.

Claude Code 2.1.33 added two hook events for multi-agent workflows: `TeammateIdle` and `TaskCompleted`. She can attach hooks to those events.

The same release added support for restricting which sub-agents can be spawned. The restriction goes in the agent's "tools" frontmatter, the header block of its definition, using the `Task(agent_type)` syntax:

```yaml
tools: Task(agent_type)
```

Aisha replaces `agent_type` with the type of sub-agent she means.